Incremental growth, one flow at a time, is how a working shopping or merchant agent can be expanded with the Claude for commerce plugin for Claude Code. A newly added flow does not arrive as a bare skill: besides copying the skill, the plugin connects the tools the flow calls and writes its first eval cases, so the addition can be tested. In the plugin that ships with Anthropic's open-source blueprint, this job goes to `/add-commerce-flow`.